A bill showing $1 per million tokens for reading from the prompt cache, beside a $10 base input rate, matches the pricing of Claude Fable 5 (`claude-fable-5` on the Claude API). Writing to the cache costs more than ordinary input on this model, and the amount depends on the duration: $12.50 per million tokens for the 5-minute write and $20 per million for the 1-hour write. The 10% ratio of read price to input price should not be carried over to every Claude model, because cache read pricing varies by model.